**Can money paid for a Claude subscription be returned?**

Someone who pays for a Claude plan and later wants the money back should not assume that a refund is available. Getting the payment returned depends on one of two things being true: either a law requires the refund, or the Consumer Terms of Service expressly allow it. If neither applies, the charge stands, because Anthropic's rule for paid Claude plans is that payments are non-refundable.